Consider a script that reports an enterprise's structure through the Compliance API: its organizations, the roles and groups defined in them, and the effective organization settings. All four endpoint families share a single scope requirement. The script needs a Compliance Access Key, which the primary owner or an organization owner creates in claude.ai, and that key must carry the scope `read:compliance_org_data`.